**From call notes to a thank-you note**

After a nonprofit finishes a call with a funder, two pieces of writing remain: a write-up of the notes and a message of thanks. Claude can produce both in Claude Cowork when the user provides the notes from the conversation. The thank-you note is a draft, to be reviewed before sending. In Claude for Nonprofits, the skill that does this is named `/donor-and-funder-relations`.